**`acc.Accumulate` and `acc.AgentMessageText`**

These two methods belong to `anthropic.BetaManagedAgentsEventAccumulator`, the beta Go SDK helper for live previews in Claude Managed Agents. `Accumulate` must receive every event from the stream, including events that are not deltas. `AgentMessageText` takes `event.EventID` and, on an `event_delta`, returns the agent message's text up to that point. Open the stream with `EventDeltas: []anthropic.BetaManagedAgentsDeltaType{"agent.message"}` so deltas are sent.

```go
var acc anthropic.BetaManagedAgentsEventAccumulator
for stream.Next() {
    event := stream.Current()
    acc.Accumulate(event)
    // on an event_delta: acc.AgentMessageText(event.EventID) is the text so far
}
```